**Q: I'm new to this and want to leave `/math-proof:siege` running while I'm away. Will it pause and wait for me if something breaks?**

The skill is written so that it shouldn't. The math-proof plugin's `/math-proof:siege` instructions tell Claude that no user will answer during the session. Claude must not end its turn to ask how to proceed, wait for confirmation, or stop early because something went wrong. It is to decide by the skill's rules and continue until the protocol finishes or one of those rules says to stop. When a subagent returns an error, an interrupted result or an empty reply, that is recorded in `index.md` / `state.md` in the run directory and the run carries on. The skill treats one lost worker as normal.